Sofia answers tooling questions for her company's developers. Two colleagues report what sounds like the same Claude Code complaint about a missing plugin folder, and she is about to send both the same advice.

The exact wording separates two different problems:

```text
Plugin directory does not exist: <path>
Plugin directory not found at path: <path>
```

The first is a hook error. A hook is a command a plugin runs on an event, and it fails this way when the directory the session loaded the plugin's hooks from is gone from disk. The first step there is `/reload-plugins` at the Claude Code prompt.

The second is a separate message about an entry in a marketplace, the catalog Claude Code installs plugins from. Sofia should ask each colleague for the exact text before replying.